**Tried guessing `AnthropicAuthenticationException` in C# and it doesn't exist. What are the real 4xx names in the Claude SDK?**

The C# names don't always mirror the Python and TypeScript ones. A 401 is `AnthropicUnauthorizedException`, and a 403 is `AnthropicForbiddenException`. The 4xx classes are in the `Anthropic.Exceptions` namespace:

- 400: `AnthropicBadRequestException`
- 401: `AnthropicUnauthorizedException`
- 403: `AnthropicForbiddenException`
- 404: `AnthropicNotFoundException`
- 409: `AnthropicConflictException`
- 413: `AnthropicContentTooLargeException`
- 422: `AnthropicUnprocessableEntityException`
- 429: `AnthropicRateLimitException`

If you want a single handler for the whole range, `Anthropic4xxException` catches every 4xx response from the Claude API. Since a class also catches its subclasses, list the per-status `catch` blocks you care about first and leave `Anthropic4xxException` for last.